`GetFile`, under the IAM service prefix `aws-external-anthropic`, authorizes two routes on Claude Platform on AWS: `GET /v1/files/{id}` for metadata and `GET /v1/files/{id}/content` for the bytes. Granting it therefore allows downloads, even to a principal that has read-only access. The remaining Files routes have one action each: `CreateFile` for `POST /v1/files`, `ListFiles` for `GET /v1/files`, and `DeleteFile` for `DELETE /v1/files/{id}`. All four are CloudTrail Data events.